# Troubleshooting: a Claude Agent SDK option name seems to be missing

**Symptom.** You know an option from a Claude Agent SDK sample in one language and cannot find it among the fields for the other language.

**Cause.** The two SDKs spell multi-word feature options differently. The TypeScript `Options` object uses camelCase, and the Python `ClaudeAgentOptions` uses snake_case, as in `permissionMode` and `permission_mode`.

**Case 1: `canUseTool` is absent in Python.** Look for `can_use_tool`. Under either name, the option takes your own approval callback for tool calls, which is how an application handles tool approval requests.

**Case 2: `fork_session` is absent in TypeScript.** The TypeScript spelling is `forkSession`. It branches a session. If the aim was to continue a stored session, the option you want is `resume`, and that name is shared by both languages.

**Case 3: you are searching for a second spelling of `skills` or `plugins`.** None exists. `skills` decides which skills load and `plugins` decides which plugins load, with identical names in TypeScript and Python. The same holds for the single-word options `agents`, `hooks`, `resume`, `effort` and `sandbox`.

**Case 4: converting the case does not produce a match.** TypeScript's `additionalDirectories` corresponds to `add_dirs` in Python. Both add paths that tools can reach outside the working directory.

**Check.** A pair that follows the rule looks like this:

```typescript
const options = { maxTurns: 8 };
```

```python
options = ClaudeAgentOptions(max_turns=8)
```

The `Options` and `ClaudeAgentOptions` references give each option's type and default.